**Recovering from `HeaderMismatch` as an MCP client**

`HeaderMismatch` (JSON-RPC code `-32020`) is the error with which a Model Context Protocol (MCP) server rejects a Streamable HTTP request whose headers disagree with its body or lack required entries. In protocol version 2026-07-28, if the cause is that required `Mcp-Param-*` headers are missing or do not match the body, the client SHOULD call `tools/list` to check for changes to the tool's `inputSchema`. It SHOULD then retry the original request with the appropriate headers.